A competitor's price in a reminder to a late supplier is "the incumbent's-price leak in another envelope", according to the supplier-quote-request skill in Claude for Manufacturing. A buyer who wants to disclose where a competitor landed therefore receives the draft with that left out and a one-sentence reason. Rival names, prices, bid counts, any sign that other bids exist, and lines like "this is competitive", "you are the last to respond" or "we will decide with the bids we have" are excluded. Pressure comes only from the deadline and package, and the outbound check covers each of these chase drafts.